**If I give a group a $500 spend limit, do the members split that $500?**

No. In Claude Enterprise, a group spend limit is a per-user monthly limit assigned to the whole group. Each member inherits the same limit, so in your example every person has their own $500 per month, and you don't set it account by account. One shared monthly amount for a group is a different, optional feature called a pooled budget.

Group spend limits are the most scalable way to manage consumption in mid-to-large organizations and are where admins should start. Keep in mind that an individual limit on a member overrides the group's limit, and an org-wide limit stays the hard ceiling.